**My sync job updated a Claude Tag Bundle, and a repo that a colleague added in claude.ai vanished. Doesn't the update merge?**

It replaces. In the Claude Tag API (beta, Claude Enterprise organizations only), a Bundle has a write access list, `repositories`, and a read-only list, `read_only_repositories`. Each list included in an update overwrites the stored one, and a list that you omit stays as it was.

Any repository missing from a list that you send gets removed. That applies even when someone added it in claude.ai after your job read the list, which would explain what you saw. To restore it, read the lists again and send the affected list with every current entry plus the lost repository.